**`.system(...)` vs `.systemOfTextBlockParams(...)` in the Claude Java SDK: just two spellings of the same thing?**

They differ in one way that matters for prompt caching. `.system(String)` takes plain text, and that overload cannot carry cache control. `.systemOfTextBlockParams(...)` takes a list of `TextBlockParam` objects, and a `TextBlockParam` accepts `.cacheControl(...)`. When you want to mark the system prompt for caching, use the list form.

```java
import com.anthropic.models.messages.TextBlockParam;
import com.anthropic.models.messages.CacheControlEphemeral;

.systemOfTextBlockParams(List.of(
    TextBlockParam.builder()
        .text(longSystemPrompt)
        .cacheControl(CacheControlEphemeral.builder().build())
        .build()))
```

`CacheControlEphemeral` is the type that holds the cache setting, and its builder optionally takes a `.ttl(...)` of `TTL_5M` or `TTL_1H`. Check `response.usage().cacheReadInputTokens()` afterward to verify cache hits.